The Pennylane connector's listing in the claude.com marketplace describes where its numbers originate. According to the listing, figures come straight from the ledger of Pennylane, the accounting and financial management platform, and they are computed server-side. The stated consequence is that Claude doesn't recalculate amounts itself when it answers a user's questions about Pennylane data.